A retail analytics service asks an agent for a one-page sales summary, but reuses acceptance criteria from another job that demand a twenty-tab workbook. The run stops, and the session is no longer working.

Claude Managed Agents (beta) reports this kind of mismatch. With an outcome, the `user.define_outcome` event supplies a `description` of the task and a `rubric` of criteria, and a separate grader scores the work. A `span.outcome_evaluation_end` event whose `result` is `failed` means the rubric fundamentally doesn't match the task, for example when the description and rubric contradict each other. The session then goes `idle`.

This differs from `needs_revision`, where the agent starts another iteration. After `failed`, the developer should compare the description with the rubric, resolve the conflict between summary and workbook, and send a new `user.define_outcome`.